Zoom Cobrowse comes with browser and security constraints, which the Cobrowse runbook of the Zoom plugin for Claude says to confirm during preflight. HTTPS is required, except for loopback or local development. CSP (Content Security Policy) and CORS (Cross-Origin Resource Sharing) settings must allow Zoom domains. Third-party cookie and privacy settings can also affect reconnect behavior.